`/compact` in Claude Code replaces the current conversation with a shorter, summarized one. Because the prompt cache only helps when a request begins with the same tokens as before, nothing in the new conversation matches what was cached, although the system prompt that sits in front of it survives. Producing the summary is cheap as long as the old conversation is still in the cache. For that reason, compacting costs a lot less before a long break than after one.